**`limit` on List API Keys**

`limit` is an optional numeric query parameter of the Claude API's beta List API Keys endpoint, `GET /v1/organizations/api_keys`. It sets how many items are returned per page. The default is `20`, the minimum is `1`, and the maximum is `1000`. This request asks for pages of 100 keys:

```bash
curl "https://api.anthropic.com/v1/organizations/api_keys?limit=100" \
    -H 'anthropic-version: 2026-10-21' \
    -H "Authorization: Bearer $ANTHROPIC_API_KEY"
```